Two questions drive verification of Anthropic's Access Transparency transparency log (beta): is this event at its position in the log, and does the newest checkpoint extend the one I saved earlier? The Compliance API answers the first with an inclusion proof from `GET /inclusion` and the second with a consistency proof from `GET /consistency`. Treat both as shortcuts, since the same proofs can be derived from the log's hash tiles. Whatever hashes they return get their authority only from being verified against a signed checkpoint, the log's signed statement of its root hash.